**Where does an MCP server's URL live in Claude Managed Agents: on the environment, the session or the agent?**

On the agent. The body of `POST /v1/agents` has a top-level `mcp_servers` array, and an entry such as the one below gives the server's `type`, `name` and `url`. Keep authentication out of this declaration. Credentials belong in a vault, a separate credential store that a session attaches through `vault_ids`.

```bash
curl -X POST https://api.anthropic.com/v1/agents \
  -H "Content-Type: application/json" \
  -H "x-api-key: $ANTHROPIC_API_KEY" \
  -H "anthropic-version: 2026-10-21" \
  -H "anthropic-beta: managed-agents-2026-04-01" \
  -d '{
    "name": "MCP Agent",
    "model": "claude-opus-5-6",
    "mcp_servers": [
      { "type": "url", "name": "my-tools", "url": "https://my-mcp-server.example.com/sse" }
    ],
    "tools": [
      { "type": "mcp_toolset", "mcp_server_name": "my-tools" }
    ]
  }'
```